**Questions a support manager asks about Claude and incoming tickets**

*What does Claude actually do in a ticket routing system?*

It classifies customer support tickets, sorting them by intent (what the customer wants), by urgency and by other criteria. Through the Claude API, a team writes a classification prompt, deploys it, and afterward evaluates the routing and improves it.

*Our customers write long, rambling messages. Is that a problem?*

Complex, unstructured text is one of the indicators for picking an LLM such as Claude over traditional machine learning (ML). Traditional ML models often have trouble with unstructured data and need extensive feature engineering, which is the work of turning raw input into signals a model can use. Claude's language understanding lets it classify accurately from what a ticket says and the context around it, without depending on a strict ontological structure.

*How will my agents know why a ticket landed in their queue?*

Claude can supply a short explanation with each classification. Those explanations help a team trust the automation, and they help the team adjust it when an adjustment is needed. Many traditional ML models reveal little about how they reached a decision.

*We get tickets in several languages. Do we need one classifier for each?*

Not with Claude. Traditional ML approaches typically call for a separate model or an extensive translation process for every supported language. Claude's multilingual capabilities let it classify tickets written in various languages with neither of these, which streamlines support for a global customer base.